Two teams at a logistics company want sourced answers from freight-handling guides. One calls `claude-haiku-5-5` through Microsoft Foundry, the other calls `claude-sonnet-5-6` on Google Cloud, and both suspect that they need a beta program or a different model first.

Neither team has to move. Citations, the Claude feature that returns the document passages supporting each claim, is stable, and all active Claude models support it, including those two. It is stable on each of these platforms:

- Claude API
- Amazon Bedrock, including bedrock-runtime
- Claude Platform on AWS
- Claude Models on Google Cloud, both Anthropic managed and Google managed
- Microsoft Foundry

Each team keeps its model and platform and turns the feature on by setting `citations.enabled=true` on every document in the request. The documents can be PDFs, plain text or custom content.